**Q: Hi all, I just started using Claude Code this week and I like to read up on the company behind a tool. Does Anthropic have a site with trust and safety information?**

Yes. One place to look is the Anthropic Trust Center, which you can find at https://trust.anthropic.com. It is one of two sites that Anthropic points Claude Code users to for more information on trust and safety. The second is the Transparency Hub, at https://www.anthropic.com/transparency, so reading both covers the pair.

If you ever discover a security vulnerability in Claude Code, that goes to a separate destination. Anthropic manages its security program through HackerOne and takes vulnerability reports through a submission form there: https://hackerone.com/4f1f16ba-10d3-4d09-9ecc-c721aad90f24/embedded_submissions/new